**Four mistaken beliefs about Claude, corrected**

*"Human feedback means people wrote the ideal answers for the model to copy."* In reinforcement learning from human feedback (RLHF), the feedback takes the form of rankings. People put two or more example texts in order, and the reinforcement learning process then pushes the model toward outputs resembling the ones placed higher. The technique trains a pretrained language model to act in line with human preferences, for instance by following instructions better or behaving more like a chatbot. Claude went through RLHF training to become a more helpful assistant.

*"Temperature only swaps synonyms."* Temperature, the parameter controlling randomness in a model's predictions, can reach further. High values bring creative, diverse output with varied phrasing, and in fiction the answers can differ too. Low values keep the output conservative and close to the most probable phrasing and answers.

*"A cloud provider will give me repeatable output at temperature 0, even if Anthropic's API doesn't."* Neither route does. Whether inference runs on Anthropic's first-party service or through a third-party cloud provider, a temperature of 0 leaves results short of fully deterministic, so the same input might yield different outputs from one API call to the next.

*"Time to first token is the time to get the whole reply, and only the model determines it."* Time to first token (TTFT) ends when the first output token has been generated after a prompt is received, and a smaller value means an earlier start to the response. Model size is one possible influence. Hardware capabilities, network conditions, and prompt complexity are three more.